After an acquisition, a ticket-resale marketplace has to move its Claude usage onto the parent company's cloud account, which could be AWS or Google Cloud. It currently uses the Claude API for listing descriptions through the Messages API and for a pricing agent on Managed Agents. The developer fears losing the request timings in his dashboards.

Those timings come from OpenTelemetry tracing in the Anthropic SDK, and two cloud platforms match the Claude API's support for it: Claude Platform on AWS and Claude Models on Google Cloud (Anthropic managed). Both have the Messages API and Managed Agents as Available, on all models.

The exact platform name matters. Amazon Bedrock, Amazon Bedrock (bedrock-runtime), and Claude Models on Google Cloud (Google managed) list SDK tracing for the Messages API only, so the pricing agent's traffic isn't listed as covered there.